**Q: I figured any Zoom app with a Client ID and Client Secret can use the device code login out of the box. Is that so?**

Credentials alone aren't enough. Zoom's Device Authorization Flow, where a browserless device shows a short code and the user approves on a phone or computer, must be enabled in the app's settings. The feature flag to turn on is called "Use App on Device". The Zoom plugin's OAuth flows guide lists this as a warning among the key points for the flow. The Client ID and Client Secret remain required as well, so a working setup has both credentials plus that flag enabled on the app.